**Q: We serve login from one subdomain and tokens from another. I assumed that's fine for an MCP connector in Claude for Word as long as both are ours?**

That layout won't work. For connector OAuth sign-in in the Claude Office add-ins on a third-party platform, four metadata values must share the authorization server's scheme, host, and port: `issuer`, `authorization_endpoint`, `token_endpoint`, and `registration_endpoint`. If any one of them points to another origin, the add-in refuses the metadata. When the MCP server serves the metadata itself, the required origin is the MCP server's own. The authorization server must also use `https`.